**Does the Cookbook's scheduled repo reviewer start over with a full review every cycle?**

No. In the Claude Cookbook recipe "Build a scheduled repository reviewer", built on the Claude Agent SDK, only the first run is a full baseline review of the repository. Each run after that resumes the session of the run before it and begins from the findings the agent has already reported. What you read each cycle is a short follow-up. That follow-up echoes the findings of the prior review, and the echo is your proof that the reviewer carried its earlier work forward.